A developer at an appliance maker is building a help assistant. Every request includes the same long product manual and a set of sample answers, so the bill and the wait both grow with that repeated material.

Prompt caching on the Claude Platform is meant for this. It lets developers give Claude background knowledge and examples, and Anthropic says it reduces costs by up to approximately 97% and latency by approximately 60% for long prompts. The cost figure is an upper bound, and both numbers apply to long prompts such as one carrying a full manual. Cache prices differ by model: a cache read costs $0.10 per million tokens (MTok) on Sonnet 5.5 and $0.20 / MTok on Opus 5.5. Those listed prices reflect a 5-minute TTL (time to live) for the cache.